`paused_reason.error.type` tells why a Claude Managed Agents (beta) scheduled deployment was paused by a failure. It mirrors the `error.type` of the failed deployment run, the record of the cron trigger that could not create a session. Unrecoverable session-creation errors cause this, for example `environment_archived_error`, `vault_archived_error` and `vault_not_found_error`. The deployment is brought back by fixing the resource that it references, or by updating it to use another one, and then unpausing with `client.beta.deployments.unpause(id)`.